**Q: A new engineer starts next week and I'd love our onboarding script to bring them into our Claude Console organization. All I have is their email address. How do I do that in Python, and can I see when the offer lapses?**

Create an invite with the Claude Admin API, passing the email address and the organization role:

```python
import anthropic

client = anthropic.Anthropic()

invite = client.organization.invites.create(email="user@example.com", role="developer")

print(f"id: {invite.id}")
print(f"email: {invite.email}")
print(f"status: {invite.status}")
print(f"expires_at: {invite.expires_at}")
```

The returned invite has `id`, `email`, `status`, and `expires_at`, which gives its expiry time. By default, inviting a member is a sensitive action in a Claude Console organization and accepts only an `org:admin` access token, so set `ANTHROPIC_AUTH_TOKEN` and unset `ANTHROPIC_API_KEY`.